The starter agent runs, but Alicia, a content producer, needs it to behave like her own: different instructions, extra abilities, tighter control over what it may do. She wonders where people usually go from here. Her project was created by `/new-sdk-app`, the command in the Agent SDK Development Plugin (agent-sdk-dev, in anthropics/claude-plugins-official) for new Claude Agent SDK applications.

As part of the getting-started guide it calls for once setup is complete and verified, the command tells Claude to show the user four common next steps:

- how to customize the system prompt
- how to add custom tools via MCP
- how to configure permissions
- how to create subagents

Alicia's wishes map onto the first three: the system prompt for instructions, custom tools via MCP for extra abilities, and permissions for control. Creating subagents completes the list.